Subagent delegation on Claude Fable 5.2, where the model hands parts of a task to other agents, varies with two things: your harness (the code and prompts that run the model) and the tasks you give it. In an agentic coding product whose prompts invite delegation, Claude Fable 5.2 delegates readily. That has a budget effect, because subagents can make up a large part of what a session costs.